A stargazing app lets Claude look up where an observing site lies. Its Go developer typed the lookup's JSON schema by hand and misplaced a nested brace twice.

With the Anthropic Go SDK, a tool's input schema can be derived from a tagged struct instead. The `json` tag names the field and `jsonschema_description` explains it. A reflector from `github.com/invopop/jsonschema` reads the struct, and its `Properties` and `Required` values fill an `anthropic.ToolInputSchemaParam`:

```go
type GetCoordinatesInput struct {
	Location string `json:"location" jsonschema_description:"The location to look up."`
}

func GenerateSchema[T any]() anthropic.ToolInputSchemaParam {
	reflector := jsonschema.Reflector{
		AllowAdditionalProperties: false,
		DoNotReference:            true,
	}
	var v T
	schema := reflector.Reflect(v)
	return anthropic.ToolInputSchemaParam{
		Properties: schema.Properties,
		Required:   schema.Required,
	}
}

var GetCoordinatesInputSchema = GenerateSchema[GetCoordinatesInput]()
```

The resulting variable goes into the `InputSchema` field of the tool's `anthropic.ToolParam`.